**Our deployment is just called `team-prod`, and it runs Sonnet 5.5. How does Claude Code know which model to fall back to when a request gets flagged?**

On Amazon Bedrock, Google Cloud's Agent Platform, and Microsoft Foundry, a name like `team-prod` is one Claude Code doesn't recognize, so you supply a mapping. If the deployment runs Opus 5 or later or Sonnet 5.5 or later, map that version's ID to the deployment name in the `modelOverrides` setting. Then follow that version's setup for automatic fallback, which re-runs requests flagged by a safety classifier. For Sonnet 5.5, you start the session with the full model ID and put another Sonnet model's ID in `ANTHROPIC_DEFAULT_SONNET_MODEL`, besides setting `ANTHROPIC_DEFAULT_OPUS_MODEL`. Without a mapping, Claude Code v2.1.312 or later uses the same fallback models as it would for a Fable model.